**How would I get an agent to cite building code sections when it reviews reports?**

Our codebase already has `lookup_building_code` and `search_building_code` functions. I want Claude to review structural reports and point to the exact code section behind each flagged item.

Expose those two functions to Claude as tools. A compliance review agent can be built with tools that are only thin wrappers around `lookup_building_code` and `search_building_code`. Using the tool runner, which is in beta in the Claude SDKs and handles the loop of tool calls and results, you wrap each function in a short tool definition. In TypeScript, each definition carries its own schema in Zod, a library for declaring and validating data shapes.

Claude decides when to call either tool, your existing code executes it, and the agent cites specific building code sections in every finding it writes.